Seat tier in Claude for Government sets two things: how much Claude usage you get and which Claude models you are allowed to use. The tier appears as a read-only field on the Account tab, while the usage it grants is shown on the Usage tab. If the tier listed for you is wrong, ask your organization's owner.